**Checking my understanding of the Zoom plugin's virtual-agent skill: the campaign ID and entry ID variables are both optional, and the entry ID is for when I'm not in campaign mode. Correct?**

Yes, on both points. The virtual-agent skill in the partner-built Zoom plugin, part of Anthropic's knowledge-work-plugins repository, marks both of these Zoom Virtual Agent variables as optional and gives each its own condition.

`ZVA_CAMPAIGN_ID` is a campaign identifier, used when you switch campaigns programmatically. `ZVA_ENTRY_ID` is an entry ID path, used when campaign mode is not in use. Both sit in the Web Embed Runtime group of the skill's environment-variables reference, next to `ZVA_API_KEY` and `ZVA_ENV`. The campaign and entry settings themselves are in the Zoom admin portal under AI Management.